**I've heard the default template in Anthropic's law-student case-brief skill wants the holding in a single sentence. True, and what about the other parts?**

True. The default template of the claude-for-legal case-brief skill asks for a one-sentence holding that gives yes/no plus the rule. Facts are limited to those the court relied on, in two to four sentences. Procedural posture, meaning how the case got to this court, takes one sentence. The issue is the question the court answered, phrased as a yes/no question. Reasoning gets three to five sentences on the court's logic, which the template calls "where the law is". The rule is the portable takeaway you would put in your outline.